`/design-sync` can publish a Design System artifact from Claude Code v2.1.334 or later, or from v2.1.329 or later when feature-flag fetching is on. From v2.1.334, `DISABLE_TELEMETRY`, `DO_NOT_TRACK`, or `CLAUDE_CODE_DISABLE_FEATURE_FLAGS` may stay set, so update if you use one on an earlier version. Publishing with one of them set has a further condition: `ANTHROPIC_BASE_URL` must be unset or point at `api.anthropic.com`.